**Q: New to Claude Code here. What happens if one of my connected tools wants me to log in right in the middle of Claude using it?**

Claude Code shows you a sign-in prompt. Version 2.1.349, released on December 16, 2026, added a prompt that appears when authentication is requested during a tool call, meaning the moment when Claude is using one of the connected tools. The prompt covered two kinds of connection: MCP servers, which connect to Claude Code through the open MCP standard, and claude.ai connectors. If you aren't sure whether your installation includes it, check the version and look for 2.1.349 or later:

```bash
claude --version
```